An MCP (Model Context Protocol) tool can declare how it behaves through four boolean hints. A tool that leaves the environment unmodified is marked `readOnlyHint: True`. One that performs no destructive operations gets `destructiveHint: False`. If calling it repeatedly has no additional effect, it carries `idempotentHint: True`, and if it does not interact with external entities, `openWorldHint: False`. Together with a human-readable "title", these hints go in the `annotations` dictionary of FastMCP's `@mcp.tool` decorator, as shown in the Python guide of Anthropic's mcp-builder skill.